**I copied my AWS client setup over to Microsoft Foundry and wrote `foundry.NewClient(ctx, cfg)`. What am I getting wrong?**

Drop the context. In the Anthropic Go SDK, the Foundry constructor is `foundry.NewClient(cfg)`, and its only argument is a `foundry.ClientConfig`. The two-argument form belongs to the beta clients `anthropicaws.NewClient(ctx, cfg)` and `googlecloud.NewClient(ctx, cfg)`.

```go
import "github.com/anthropics/anthropic-sdk-go/v2/foundry"

// cfg is a foundry.ClientConfig
foundry.NewClient(cfg)
```

The config needs a credential and a resource. Set `APIKey` for the credential, or `AzureADTokenProvider` if you authenticate with Microsoft Entra ID, and set `Resource` to name the resource. As an alternative to those config fields, export the `ANTHROPIC_FOUNDRY_API_KEY` and `ANTHROPIC_FOUNDRY_RESOURCE` environment variables.